**Which git command does `clean_gone` use to delete branches, and what does it print along the way?**

Each [gone] branch, meaning one deleted on the remote but still present locally, is deleted with `git branch -D "$branch"`. The `clean_gone` command in the commit-commands plugin (anthropics/claude-plugins-official) runs that deletion after it has dealt with any worktree for the branch. The end of each loop pass looks like this:

```bash
# Delete the branch
echo "  Deleting branch: $branch"
git branch -D "$branch"
```

Three messages can appear as the script runs. "Processing branch" is echoed at the start of each branch, "Removing worktree" is echoed when a worktree is about to be removed, and "Deleting branch" is echoed just before the deletion.